**Q: I want to find the quickest Claude effort level that still does the job. My plan is to run my whole test set at one level this morning, then the next level after lunch. Anything wrong with that?**

Sweeping effort levels on an eval is the right method, but the schedule will distort your timings. Latency on the Claude API depends on traffic load, time of day and the network, as well as on the model and workload. Finish one level before starting the next, and a difference in seconds could reflect when the requests ran instead of the effort setting, which governs how many tokens the model spends.

Interleave the levels in time: alternate among them throughout the run, so each level meets similar conditions. Then read the seconds together with the eval's quality scores.